`help:dismiss` is the Claude Code keybinding action that closes the help menu. Its default key is Escape. The action is available in the `Help` context, which applies while the help menu is visible. Contexts decide where a block of bindings takes effect, so a new key for `help:dismiss` goes in a block of `~/.claude/keybindings.json` whose `context` field is `Help`.